Model Context Protocol (MCP) tools that build up state on the server, such as one accessing an agent, are called persistent tools and usually need a persistent storage layer anyway. They stay supported when a server asks the client for input, through a workflow that leverages Tasks and differs slightly from the one for stateless, ephemeral tools, although the data structures are shared. This design comes from SEP-2322 (Multi Round-Trip Requests, created 2026-02-03), whose main optimization target is the ephemeral case. For binding requirements, the current MCP specification takes precedence over that Final record.